**My tool returns a parsed object. When I log it in a trace for `/claude-api build-eval`, can `content` hold that object directly?**

Serialize it first. In a trace file (`traces/<id>_rep<k>.json`, a JSON list of turns), tool arguments and tool results are both stored as strings in `content`, with the arguments pretty-printed. The call, the result and the final reply are three separate entries:

```json
[
  {"role": "tool_call", "name": "get_quote",
   "content": "{\n  \"symbol\": \"AAPL\"\n}",
   "thinking": "Need the current price."},
  {"role": "tool_result", "content": "{\"price\": 187.42}"},
  {"role": "assistant", "content": "AAPL is trading at $187.42."}
]
```

The escaped quotes show that each payload is a string. The optional `thinking` field holds extended thinking and sits on the assistant or tool_call turn that it preceded.